Once a Claude Managed Agents session exists, a Java program gives it work by posting an event. The call needs to know which session receives the event and what the event is, in that order: the ID from `session.id()`, then an `EventSendParams` object. One precaution comes before it, which is to open the session's event stream, since events from before the opening are not delivered on it. The beta method that takes these two arguments is `client.beta().sessions().events().send(...)`.

```java
var params = EventSendParams.builder()
    .addEvent(BetaManagedAgentsUserMessageEventParams.builder()
        .addTextContent("Review the auth module")
        .build())
    .build();
client.beta().sessions().events().send(session.id(), params);
```